Two API keys and two workspaces fit into a single usage query, so a Claude Console organization doesn't need a separate call for each ID:

```bash
curl "https://api.anthropic.com/v1/organizations/usage_report/messages?\
starting_at=2025-01-01T00:00:00Z&\
ending_at=2025-01-08T00:00:00Z&\
api_key_ids[]=apikey_01Rj2N8SVvo6BePZj99NhmiT&\
api_key_ids[]=apikey_01ABC123DEF456GHI789JKL&\
workspace_ids[]=wrkspc_01JwQvzr7rXLA5AGx3HKfFUJ&\
workspace_ids[]=wrkspc_01XYZ789ABC123DEF456MNO&\
bucket_width=1d" \
  -H "anthropic-version: 2026-10-21" \
  -H "x-api-key: $ANTHROPIC_ADMIN_KEY"
```

On this endpoint of the legacy Usage and Cost API, the technique is to repeat `api_key_ids[]` for every key and `workspace_ids[]` for every workspace.